**Questions and Answers: The Viator App for Claude**

*What is the Viator app, and where is it listed?*
It is a travel app in the Claude marketplace on claude.com, at claude.com/marketplace/plugins/viator. Its tagline reads "Book travel experiences around the world".

*What does it search?*
The app searches Viator's catalog, which covers tours, attractions and experiences. Users phrase their searches in natural language, and the app is meant for both discovering and booking things to do.

*How many tools does the Viator app provide, and what are they called?*
There are two. One is named `search_experiences` and the other is named `get_experience_details`. Both appear under the "Tools" heading of the marketplace listing, which gives their names without further description.

*What do the results contain?*
Viator's listing says that every result focuses on practical details. It doesn't enumerate which details those are.

*Why are results organized around practical details?*
The reason given in the listing is ease of comparison. With the practical information in each result, Viator says, a user can compare experiences and has no need to jump between pages or tabs.

*Whose description is this?*
The statements about results and comparison come from Viator's listing in the Claude marketplace. They are the listing's account of how the app works, and the two tool names, `search_experiences` and `get_experience_details`, are taken from the same listing.